The scientific-problem-selection skill, part of the bio-research plugin in Anthropic's anthropics/knowledge-work-plugins repository, handles strategic questions by drawing on whichever of its numbered modules, called skills, are most appropriate to the question. Skills 1-4 serve future project planning: ideation, risk, optimization and parameters. Skills 5-7 serve current project navigation: decision trees, adversity and inversion. Skill 8 is for communication and synthesis, and Skill 9 is for comprehensive workflow orchestration.